During a Kubernetes rollback of self-hosted Claude Managed Agents, a developer at a sports-statistics site watches Helm wait silently on the old server chart. When it fails, she looks for the reason and finds nothing left to read.

The explanation was in the migration log, and a failed migration's log disappears. It has to be read in another terminal while Helm is still waiting, with `$server` set to the server Deployment's name:

```bash
kubectl -n cma-server logs job/$server-migrate
```

The release number after `binary:` tells her whether she has the right log. It should be the old release's number. If the new release's appears, she runs the command again.

Since she missed it, she repeats the server deploy and reads the log this time:

```bash
helm upgrade cma-server kubernetes/server/chart --namespace cma-server -f cma-server-values.yaml --wait
```